A hypothetical price increase of 10-20% is the closing test on a diligence call with a target company's customer, who is asked how it would react. Earlier questions explore how the customer came across the company, why it picked it, which other options it weighed, the company's strengths and areas for improvement, and the likelihood of renewal or expansion plus what could alter it. These are the customer reference call questions suggested by dd-meeting-prep, a private-equity skill from Anthropic.